A project coordinator at a publishing house is tired of proposals that never say who does what, who is told, or who signs off. Three tables in the output template of the `/change-request` skill, part of Anthropic's Operations plugin, hold those answers:

```markdown
### Implementation Plan
| Step | Owner | Timeline | Dependencies |

### Communication Plan
| Audience | Message | Channel | Timing |

### Approvals Required
| Approver | Role | Status |
```

The Implementation Plan gives every step a person, a date and what it depends on. The Communication Plan records who hears about the change, what they are told, how and when. Approvals Required names each approver with a role and a status, which the template shows as Pending. She gets all three by running the command with a description of her change.